Headings, bullets and bold text in a system prompt might be echoed in what Claude writes back. A team that wants plainer answers from a current Claude model, such as Claude 4.6 and later models or Claude Haiku 4.5, can rewrite those instructions as ordinary paragraphs, since less Markdown going in can mean less Markdown coming out. This technique is known as matching your prompt style to the output you want, and it can lower the amount of Markdown without promising to remove all of it.